A developer who wants to read Claude API spans directly in a terminal can have OpenTelemetry print each one to the console. With the Anthropic Python SDK this takes three import lines and three setup lines, all placed above the first request that should be traced. Printing is the job of `ConsoleSpanExporter`, which is handed to a `SimpleSpanProcessor` and attached to a `TracerProvider` through `add_span_processor`; `trace.set_tracer_provider` then registers that provider.

```python
from anthropic import Anthropic
from opentelemetry import trace
from opentelemetry.sdk.trace import TracerProvider
from opentelemetry.sdk.trace.export import ConsoleSpanExporter, SimpleSpanProcessor

provider = TracerProvider()
provider.add_span_processor(SimpleSpanProcessor(ConsoleSpanExporter()))
trace.set_tracer_provider(provider)

client = Anthropic()
```